The owner of an online clothing shop is bothered that returning customers must repeat their sizes and tastes to the shopping assistant on every visit. He also wants brand information that all customers share and that the assistant cannot alter.

Memory stores in Claude Managed Agents are the feature to study, and `CMA_remember_user_preferences.ipynb` in the anthropics/claude-cookbooks repository teaches them. Its shopping agent learns a customer's preferences in one session and recalls them in the next.

The notebook covers creating a store with `memory_stores.create` and attaching it through `resources`, with per-attachment `instructions`. It shows how to inspect and seed memories from your own application. It also combines two stores in the way that he needs: a per-customer read-write store for individual preferences, and a brand-wide read-only store alongside it.